**If I send one new host in a Claude Tag Bundle Domain update, does it get appended to the hosts already there?**

No. You send the list whole, so include the hosts you want to keep along with the new one.

In the Claude API's beta Update Bundle Domain request, `match` defines which requests the network rule covers. It has four optional fields: `hosts`, `methods`, `path_patterns`, and `ports`. Whichever of them you include is taken as the complete list for that field, and whichever you omit stays as it was. For a rule that covers `example.com` and should also cover `*.example.com`, list both:

```json
{
  "match": {
    "hosts": ["example.com", "*.example.com"]
  }
}
```

That body leaves `methods`, `path_patterns`, and `ports` untouched.